An operations assistant at a logistics company is asked to make the next round of voice guidelines more complete. He doesn't know what material was lacking or what to do about it.

The place to look, in guidelines made from the template of Tribe AI's Brand Voice plugin for Claude Cowork, is the "Data Gaps & Recommendations" section. It covers what is missing and the specific actions that would fill those gaps. The format is a Markdown checklist:

```markdown
- [ ] [Gap 1]: [recommendation to fill it]
- [ ] [Gap 2]: [recommendation to fill it]
```

Each line pairs one gap with a recommendation for filling it, so no shortfall is listed without a next step. The checkbox at the start of every line lets him treat the section as a task list and work through it item by item.